`/product-legal:customize`, from the product-legal plugin in Anthropic's claude-for-legal repository, has Claude show a "customizable map" before asking what the user wants to change. The map is a grouped listing of the product counsel profile with a one-line summary of each current value. It has eight areas: Company / who you are, Launch review process, Review framework, Risk calibration, Marketing claims, People, Workflow and Integrations.